Only a Lead Maintainer puts forward an amendment to the Model Context Protocol's Governance document on this path, doing so after the Governance Working Group has agreed by consensus to recommend it. Once proposed, the change is handled under the amendment procedure. That sequence of recommendation, Lead Maintainer proposal and amendment procedure is the route the MCP Governance Working Group charter assigns to Governance amendments.